A youth soccer league's scheduling tool has a Claude agent write out the season's fixtures. The Java code looks for the schedule the instant the agent finishes, and sometimes it finds nothing, though the file is there when the developer checks moments later.

This is a timing behavior of Claude Managed Agents. After a session goes idle, its output files can take a few seconds to appear in the session's file list, so a listing made immediately may miss them. In the Anthropic Java SDK, the affected call is the beta session-scoped listing:

```java
var page = client.beta().files().list(FileListParams.builder()
    .scopeId(session.id())
    .addBeta("managed-agents-2026-04-01")
    .build());
```

A missing schedule in that first result does not show that the agent failed to write it. The tool can allow a few seconds after idle and then run the listing again.